Sports clubs, classes, courses and teams at work are the groups for whom one Claude marketplace plugin is intended. These are settings where several people receive a certificate and the pages should match. The plugin is called Certificate Maker, and it produces a print-ready certificate for each name on a list.